A surf-lesson booking service in Sydney would like the daily safety scan of its scheduling agent to run in the local early morning, before staff arrive. The service uses self-hosted Claude Managed Agents, and the scan is the daily check of risk detection, which flags risky agent sessions. By default that check runs at 6:00 AM UTC.

The setting `console.timezone` moves it to another zone. It takes an IANA time zone, its default is `UTC`, and its environment variable is `CMA_CONSOLE__TIMEZONE`. In the server's settings file, the dot becomes a level of nesting:

```yaml
console:
  timezone: Australia/Sydney
```

Apply the change after saving. On Docker Compose and Kubernetes, set the value in the file, not as a variable. This one setting also controls the times printed in risk detection emails, so those switch to Sydney time along with the schedule.